A litigation support manager asks for a citation check on a brief filed alongside a privilege log, and she needs to know that every authority was examined. The privilege-log-review skill in Anthropic's claude-for-legal repository (litigation-legal plugin) prescribes two passes.

In the first, Claude extracts every citation (rules, cases, statutes, local orders, record cites) and reports the count: "Found [N] citations." In the second, it checks each one against the source, without sampling and without stopping at the first five.

Coverage is then reported in this form:

```
Checked [N] of [M] citations. [K] could not be retrieved — verify manually. [J] confirmed. [I] flagged as potential miscitations. [H] flagged as misgrounded (cite exists but doesn't support the proposition).
```

The report tells her how many citations still need manual verification.